A board-game companion app resends a long rulebook with every player question and relies on prompt caching to keep that cheap. Its developer, comparing models, multiplies each input price by one fixed percentage, and the ranking comes out wrong.

No single percentage covers all Claude models. A cache read costs 2.5% of the base input price on Claude Fable 5.2, Claude Mythos 5.2, Claude Fable 5.1 and Claude Mythos 5.1. It costs 5% on Claude Opus 5.6, Claude Opus 5.5, Claude Sonnet 5.6 and Claude Sonnet 5.5. Models outside these two groups charge 10%.

Per million tokens, that gives $0.20 on Claude Fable 5.2 (2.5% of $8), $0.20 on Claude Opus 5.6 (5% of $4) and $0.10 on Claude Sonnet 5.6 (5% of $2). Claude Mythos 5.2, limited to verified organizations, matches Fable 5.2.